An administrator at a home care agency has been posting reminders that ask staff not to let Claude read their work email from Slack channels. He wants something firmer than a reminder, since the agency treats email as holding protected health information (PHI).

Claude Tag, the Claude app that works in Slack channels, can use a member's personal claude.ai connectors in a channel for that member's requests once the member allows it. To block a particular connector for everyone, he restricts it for the organization on the **Connectors** admin page at `claude.ai/admin-settings/connectors`. A connector restricted there stays restricted when Claude uses a member's connectors in a channel.

The block covers only the connectors he restricts. No organization setting turns off personal connectors in channels entirely, so members' remaining connectors must be counted among the tools that stay PHI-free.